**Pairing session: two developers read the console of a Claude agent**

Priya and Tomás are looking at the illustrated output from Anthropic's inventory agent tutorial, a Python SDK program that calls `claude-opus-5-6` on the Claude API with adaptive thinking and one lookup tool.

```text
[thinking] I need the stock and sales for MUG-7 first.
[text] I'll start with the product record.
[tool_use] MUG-7
```

**Tomás:** Where do the bracketed labels come from?

**Priya:** From the type of each content block. A response can hold `thinking`, `text` and `tool_use` blocks, and the program branches on that:

```python
match block.type:
    case "thinking" if block.thinking:
        print(f"[thinking] {block.thinking}")
    case "tool_use":
        print(f"[tool_use] {block.input['id']}")
    case "text":
        print(f"[text] {block.text}")
```

The `if` on the first case means a thinking block without text prints nothing.

**Tomás:** So a response always opens with `[thinking]`?

**Priya:** Only when it has a thinking block. That block leads when it exists, but Opus 5.6 can skip it if the next move is obvious.

**Tomás:** And the middle line, "I'll start with the product record."?

**Priya:** That is Claude's brief note before the tool call. It prints as text. The exception is a note that is a progress update, which prints as thinking.

**Tomás:** Further down there are two more `[thinking]` lines. Is it repeating itself?

**Priya:** No, that is interleaved thinking, meaning Claude reasons again each time a tool result comes back. The first thought precedes the MUG-7 lookup. The second works out that 140 units at 45 a week last about 3 weeks, and it precedes the lookup of supplier SUP-2. The third notes the 4-week lead time and comes just before the answer.